The clinical-trial-protocol skill in Anthropic's anthropics/healthcare repository fills two Synopsis rows differently for drugs and devices. The Phase row reads "Phase 2" or "Phase 3" for a drug, and "N/A" or "Pivotal Study" for a device. The Description of Study Intervention(s) row gives a drug's name, dose, route and frequency, with "Pembrolizumab 200 mg IV Q3W" as the skill's example, or a device's name, classification and a brief description of intended use. That row also describes the comparator or control.